Whenever a release freeze begins, Aiko, an engineering manager at a travel booking company, posts a notice in three chat channels and still hears that someone missed it. Her developers spend their day in Claude Code, so she wants the notice to appear there.

The Claude Code managed setting `companyAnnouncements` displays messages to all Claude Code users. Its value is an array of strings:

```json
{
  "companyAnnouncements": [
    "Release freeze starts Thursday.",
    "Post build questions in the platform channel."
  ]
}
```

Managed settings are the centrally controlled configuration for an organization. On Claude Enterprise, an Owner or Primary Owner edits the server-managed version in the admin console under Organization settings, Claude Code, Managed settings, so Aiko asks one of them to add her text. Clients signed in to the organization fetch these settings at startup and poll hourly for updates.